A finance analyst is asked to estimate how much paperwork time her company could remove from each customer conversation if software took it over. She wants a per-conversation figure from a vendor that has operated at scale, and she wants to know whose number it is.

Anthropic's case study on Attention, a company whose AI agents automate sales admin with Claude as the reasoning engine, gives two linked figures. Attention estimated that it had automated more than 1.6 million hours of admin work. It put the same estimate at about 20 minutes of admin for each client interaction. The work in question is what follows a sales call, such as updating customer records, writing follow-up emails and logging notes. In her spreadsheet, the analyst should label both numbers as Attention's own estimates, as reported in the case study.